The SDK Architecture Pattern guide, part of the partner-built Zoom plugin in Anthropic's knowledge-work-plugins repository, gives four reasons why the Zoom Video SDK's pattern works. Singletons, meaning one instance per feature, remove object lifecycle management. The observer design, implemented as delegate callbacks, produces decoupled, event-driven code. Navigation through a tree structure makes access patterns predictable. Consistency, with the same pattern used everywhere, has the benefit the guide phrases as "Learn once, apply everywhere."